**I've already implemented SEP-2322 multi round-trip requests. When an MCP task asks for input, I just retry the original `tools/call` with the answers, correct?**

No. In the MCP Tasks Extension proposal SEP-2663 (created 2026-04-27), a task's `inputRequests` (the outstanding server-to-client requests attached to an asynchronous task) look structurally similar to SEP-2322 multi round-trip requests, but the two are separate mechanisms. Task input requests reach the client in `tasks/get` responses, and the client fulfills them by sending `tasks/update` with `inputResponses`. Retrying the original method plays no part in that exchange. The multi round-trip flow on the original request applies when the server needs input before it has returned a `CreateTaskResult`, the handle that starts a task.